Two engineers at a small mapping company disagree. Sofia thinks their Model Context Protocol (MCP) server has to implement every add-on sign-in mechanism she has heard about. Ben refuses to touch any of them, fearing they would alter the basic authorization behavior that the server already relies on.

The MCP authorization specification (version 2026-07-28) settles both worries. The add-ons are MCP authorization extensions, which define additional authorization mechanisms on top of the core protocol. They are optional, so an implementation chooses whether to adopt them, and Sofia's server can skip any it has no use for. They are also additive: extensions do not modify or break core protocol functionality, and they add new capabilities while preserving core protocol behavior, which answers Ben.

The pair can keep the core flow as it is and pick only what they need from the supported list at https://github.com/modelcontextprotocol/ext-auth.